An online shop writes alt text for thousands of product photos with `claude-opus-5-6`. Before running the full catalog, the developer wants to see how much input one photo takes.

The Claude API's token counting endpoint handles images sent as base64. With the Python SDK, the developer encodes the bytes, places them in an `image` content block of the user message, and calls `client.messages.count_tokens`. The block's `source` has the type `base64`, a `media_type` and the encoded `data`; a `url` or `file` source would be rejected.

```python
import base64
import anthropic

with open("product.jpg", "rb") as f:
    image_data = base64.standard_b64encode(f.read()).decode("utf-8")

client = anthropic.Anthropic()

response = client.messages.count_tokens(
    model="claude-opus-5-6",
    messages=[
        {
            "role": "user",
            "content": [
                {
                    "type": "image",
                    "source": {
                        "type": "base64",
                        "media_type": "image/jpeg",
                        "data": image_data,
                    },
                },
                {"type": "text", "text": "Describe this image"},
            ],
        }
    ],
)
print(response.json())
```

The printed `input_tokens` value is the total for the photo and the text.